**Q: I put `aws *` in `excludedCommands`, so every AWS call skips the Claude Code sandbox, right? Then why do the ones with `--profile` still report missing credentials?**

Not every call skips it. The `sandbox.excludedCommands` list lets matching commands run outside Claude Code's Bash sandbox, but an `aws` command with `--profile` or an `AWS_PROFILE=` prefix stays sandboxed under an `aws *` pattern. Inside the sandbox, saved credentials are hidden by default.

For those commands, add the AWS credential location to `sandbox.filesystem.allowRead` in your user settings. If the profile assumes a role or uses SSO, also create `~/.aws/cli/cache` and add it to `sandbox.filesystem.allowWrite`, along with `~/.aws/sso/cache` for SSO. Any sandboxed command can then read the credentials, replace the cached ones, or leave a symlink that later makes `aws` write outside the sandbox.